**Corresponding Source: what GPLv3 counts in and out**

Corresponding Source, the GNU General Public License v3.0 (GPLv3) term for the source code needed to generate, install, run and modify a work, includes interface definition files associated with the work's source files. It also covers source code for shared libraries and dynamically linked subprograms that the work is specifically designed to require. Anything users can regenerate automatically from other parts of the Corresponding Source need not be included. For a work already in source code form, the Corresponding Source is that same work. GPLv3 appears in THIRD_PARTY_NOTICES.md in anthropics/skills as the license for FFmpeg 7.0.2.